**Q: I asked Claude Code to "add an endpoint" once, my new skill loaded, and I called it done. Is that enough testing?**

One phrasing is not enough. The way to test triggering is to ask Claude to do the relevant task in several different ways and confirm that the skill loads every time. Take a skill whose SKILL.md description covers creating or modifying an external-facing endpoint, reviewing API code, or generating an OpenAPI spec. You would request a new endpoint, request a change to an existing one, ask for a review of API code and ask for a spec, varying the wording. Skill invocations are logged in session traces. If the skill misses a case, look at the frontmatter, since that part states when it triggers.